Lena's team works in several languages, and she wants their Claude Managed Agents cloud environment to have system tools and libraries installed. The Anthropic Terraform provider, a public beta, handles this through `config.cloud.packages` on the `anthropic_beta_environment` resource, which takes one list of strings per package manager:

- `apt`: Ubuntu/Debian packages
- `cargo`: Rust packages
- `gem`: Ruby packages
- `go`: Go packages
- `npm`: Node.js packages
- `pip`: Python packages

An optional `type` string also exists, and its only available value is "packages".

```terraform
packages = { pip = ["pandas", "numpy"] }
```

Two conditions apply. Under `limited` networking, `networking.allow_package_managers` must be `true`. And omitting `packages` on update preserves the existing value, so dropping the block does not clear what Lena set earlier.